Late on a Friday, a freelance web developer has a finished change to a client's booking form and no colleague around to look at it. He wants a second pair of eyes right now, and he especially wants to know whether the code does what he said it would do.

The `analyze` component of Verity by Codacy, a plugin in the Claude marketplace, fits this moment. It runs an independent AI review of the current change on demand. Its listing describes the result as a second opinion on three things: quality, security, and whether the code matches its stated intent. That last check answers the freelancer's main question. The component is meant for when the user asks for a review or a check, so he would ask for his current change to be reviewed.